**Q: I inherited our integration with Anthropic's legacy Usage and Cost API and have been asked what else it could do. Any typical patterns, ideally with worked code?**

Five uses are common for Claude Console organizations:

- **Daily usage reports** follow token consumption trends.
- **Cost attribution** allocates expenses by workspace so that teams can be charged back.
- **Cache efficiency** tracking measures prompt caching and helps optimize it.
- **Budget monitoring** raises alerts when spending crosses a threshold.
- **CSV export** produces reports for finance teams.

The Claude Cookbook at `platform.claude.com/cookbook` has detailed implementations. Since this API is legacy, build any new integration on the Usage and Cost Analytics API, which is in beta and offers more grouping and filtering dimensions.